**What information does each invite record carry? I'd like to see who sent it and when it runs out.**

Both appear in the example response for List Invites (`GET /v1/organizations/invites`, in the Claude API's beta organization API): `created_by` is an object with `type: "user_actor"` and a `user_id`, and `expires_at` is a timestamp. The example invite looks like this:

```json
{
  "id": "invite_015gWxCN9Hfg2QhZwTK7Mdeu",
  "accepted_at": "2019-12-27T18:11:19.117Z",
  "created_by": {
    "type": "user_actor",
    "user_id": "user_01WxYzAbCdEfGhJkMnPqRsTu"
  },
  "email": "user@example.com",
  "expires_at": "2024-11-20T23:58:27.427722Z",
  "invited_at": "2024-10-30T23:58:27.427722Z",
  "rbac_group_ids": ["string"],
  "role": "admin",
  "status": "pending",
  "type": "invite"
}
```

Its `id` starts with `invite_`, its `type` is `"invite"`, and `rbac_group_ids` is an array of strings.